Nick Davis, Chief Innovation Officer at Mid-Ohio Food Collective, summed up Claude's effect on the Ohio food bank in Anthropic's case study: "Claude did not change what we believe. It changed how fast we can act on it." The belief he had just stated was that hunger is a problem of income and root causes, and that software is the Food Collective's way of getting at it one household at a time.